**So in the AWS Agents for DevSecOps plugin, pentesting is part of what the Ops agent does?**

No, penetration testing belongs to AWS Security Agent. The AWS Agents for DevSecOps plugin for Claude Code splits its work between two agents, and AWS Security Agent handles three things: automated code security scanning, penetration testing and vulnerability remediation. AWS Ops Agent has a separate set of duties, namely release readiness review of code changes, automated release testing, incident response, topology exploration and telemetry queries. A request like "Run a pentest against my staging endpoint" matches what AWS Security Agent does.